An infrastructure engineer wants Git pushes and deployments to work from the isolated Docker environment where her team runs Claude Code. Her quick fix is to mount her personal `~/.ssh` folder and her cloud credential file straight from the laptop.

This is the shortcut to avoid in a dev container, the isolated environment in which Claude Code's commands execute. Host secrets such as `~/.ssh` or cloud credential files should stay out of it. Anything mounted becomes accessible inside the container, and when Claude Code runs with `--dangerously-skip-permissions`, the container does not stop a malicious project from exfiltrating what is accessible there.

The preferred replacement is a narrower credential: a token scoped to the repository, or a short-lived token. She removes both mounts from the container's configuration and supplies one of those tokens instead.